Putting code in front of an agent and letting it submit changes for review are separate jobs in the Claude Managed Agents beta. For the first, a repository has to be mounted in the session sandbox, and the session resource type for that is `github_repository`. For the second, making pull requests, the agent connects to the GitHub MCP server. Because the platform caches GitHub repositories, future sessions on a repository that was already used get a quicker start.